Dreams, the Messages API, and every other API outside Managed Agents get the same response from a self-hosted Claude Managed Agents server: a `404` error. The remedies differ. For the Messages API and the other outside APIs, create a second SDK client that calls the Claude API or your inference provider. For Dreams, a hosted feature that your server doesn't have, remove the calls from your client.